After removing several programs to free up disk space, a materials science PhD student wants her old analysis projects back and spends an evening hunting for an installer. She won't find one. The standalone Claude Science desktop app is no longer available to download, whether to reinstall it or to use it on another computer.

She doesn't need it. Adding app work to Claude requires neither the standalone app nor access to it, and uninstalling keeps the work in the app's data folder (except on Windows with `--purge`, which permanently deletes it). On the computer where she used the app, she opens claude.ai/move-claude-science and follows the steps to choose the projects to add. On Team and Enterprise, an admin may need to allow adding work first, and organizations with HIPAA compliance enabled can't add work after March 31, 2027.